**The `results_url` field of a Message Batch**

`results_url` is a field in the response of the Claude API's Retrieve a Message Batch endpoint (`GET /v1/messages/batches/{message_batch_id}`, beta reference). It holds the URL where the batch's results are accessed. The retrieve call itself returns the `BetaMessageBatch` object rather than the results, so a client reads `results_url` from that object and then makes a separate request to the address it contains.